**`BetaBrowserScrollToInput`**

`BetaBrowserScrollToInput` is the input of the `scroll_to` action, which scrolls an element into view, in the browser toolset of the Claude platform's beta Messages API. Its `target` has `type: "ref"` and a `ref` string, such as "ref_7", returned by a prior `read_page` or `find` result.

```json
{"target": {"type": "ref", "ref": "ref_7"}}
```

References are scoped to the tab that produced them. They become stale after navigation or a major re-render.